**Self-test: setup and credential errors in the Safety Cases API**

Answer each question before reading the solution. A message read is a request to read a flagged message.

**1. A new integration receives 400 for all of its Safety Cases API calls. What two things do you verify?**

Verify that the Compliance API has been turned on, and that the `anthropic-version` header goes out with each request. Check both.

**2. Listing Safety Cases returns 404. A colleague's attempt returns 403, and another returns 401. Do these need three procedures?**

No. For a list request, all three codes lead to the same action: go through each step of the Safety Cases API's access setup, called "Get access", and compare it with what you configured.

**3. A message read returns 401. Will waiting help?**

The credential is invalid, expired, or revoked, so the fix is to get a new one. On Claude Platform the credential in question is an access token for flagged messages, and `ANTHROPIC_AUTH_TOKEN` should be unset if an old token remains in it.

**4. A team on Claude Models on Google Cloud (Anthropic managed) receives 403 on a message read. Where does it look?**

It checks its setup against every step of "Get access". The same advice holds for Claude Platform on AWS.

**5. Which two situations in this test share a remedy?**

Questions 2 and 4. A failed list request (401, 403, or 404) and a 403 on a message read on Claude Platform on AWS or Claude Models on Google Cloud (Anthropic managed) are both handled by reviewing the access steps.